# Code review: Python service leaving `bedrock-mantle` for Claude Platform on AWS

This pull request moves a service from Claude in Amazon Bedrock (the `bedrock-mantle` integration) to Claude Platform on AWS, where Anthropic operates the Claude API behind AWS authentication.

```python
from anthropic import AnthropicAWS

client = AnthropicAWS()

response = client.messages.with_raw_response.create(
    model="anthropic.claude-haiku-4-5",
    max_tokens=1024,
    messages=[{"role": "user", "content": "Hello!"}],
)
message = response.parse()
```

**Client: approved, with a dependency check.** `AnthropicAWS` is the right replacement for `AnthropicBedrockMantle`, and it would equally replace `AnthropicBedrock` or the Bedrock SDK in `bedrock-runtime` code. The platform-specific client is in beta. Make sure the dependency list switches from `anthropic[bedrock]` to `anthropic[aws]`.

**Model ID: change required.** The `anthropic.` prefix is the `bedrock-mantle` form. Claude Platform on AWS takes the plain name:

```python
    model="claude-haiku-4-5",
```

Search the repository for the `bedrock-runtime` form as well, `anthropic.claude-haiku-4-5-20251001-v1:0` with a `us.` or `global.` inference profile prefix. It maps to the same plain name.

**Workspace header: please confirm.** Inference and resource requests need `anthropic-workspace-id`. Neither Bedrock integration uses that header, so the old code had no reason to send it. State in the description how the value is supplied.

**Request IDs: suggested addition.** The call already goes through `with_raw_response`, so the headers are available but unused. Read them alongside `response.parse()`:

```python
print(response.headers.get("x-amzn-requestid"))  # AWS request ID
print(response.headers.get("request-id"))  # Anthropic request ID
```